**Q: My request to delete a skill came back as a 400. I assumed a code like `organization_on_hold` would be at the top level of the JSON, but my parser finds nothing there. Where is it?**

It is nested. For the Claude API's Delete Skill endpoint (beta, `DELETE /v1/skills/{skill_id}`), the method-specific code is the value of `error.details.error_code` in the response body. Open the `error` object, then `details`, then read `error_code`. The two codes listed for this endpoint, `organization_on_hold` and `claude_code_key_creator_not_member`, both appear at that path and both arrive with HTTP status 400. The endpoint can also return the general HTTP errors common to every method, so a failure won't always be one of those two.